**Comparison: `get_` tools and other tools in the Klaviyo plugin**

The Klaviyo plugin in the Claude marketplace lists 24 tools, spanning account details, campaigns, catalog items, events, metrics, flows, lists, segments, images and profiles. Sorting them by name gives 16 that start with `get_` and eight that start with another verb. The balance between the two kinds varies by area.

**Campaigns have both kinds.** Three of the five campaign tools use the `get_` prefix: `get_campaigns`, `get_campaign` and `get_campaign_report`. The other two are `create_campaign` and `assign_template_to_campaign_message`.

**Profiles lean toward other verbs.** Only `get_profiles` and `get_profile` carry the prefix. The remaining four profile tools are `create_profile`, `update_profile`, `subscribe_profile_to_marketing` and `unsubscribe_profile_from_marketing`.

**Flows, lists and segments have `get_` tools only.** Each area is represented by one plural and one singular name:

- Flows use `get_flows` and `get_flow`.
- Lists use `get_lists` and `get_list`.
- Segments use `get_segments` and `get_segment`.

Campaigns and profiles together account for six of the eight tools that lack the `get_` prefix. They are also the only two areas with a tool whose name begins with `create_`. Among all 24 names, `update_profile` is the single one that begins with `update_`.